**I just installed pr-review-toolkit and I'm about to commit. Which of its agents should I run first?**

Start with code-reviewer. For the step before a commit, the README of Anthropic's PR Review Toolkit plugin recommends that agent as a general quality check; it looks at CLAUDE.md compliance, style violations, bugs and code quality issues. A second agent is conditional: if your change touched error handling, also run silent-failure-hunter, which looks for silent failures in catch blocks, inappropriate fallback behavior and missing error logging. A request such as "Review this code before I commit" is one of the README's listed triggers for code-reviewer.